Chloe, a sales engineer, opens Claude Desktop after her company's move from a cloud provider to Claude Enterprise and gets a notice that her CRM add-on is installed but turned off. She assumes it broke in the move.

The add-on is a desktop extension, and it is waiting for its API key. The migration doesn't carry over extension settings that are marked sensitive, such as API keys. When the user had typed a value into such a setting, Claude installs the extension, leaves it off and notifies the user. Chloe opens **Settings > Desktop app > Extensions**, types the key again and then turns the extension on.

She has one more thing to redo. The on/off switches of a desktop extension's tools don't migrate either, so she sets them again after the migration.